**Q: I figured Claude Code's check for dangerous `rm` commands only looks at literal paths, so a target built from a shell variable gets past it. Is that how it works?**

That is not accurate for Claude Code 2.1.281. The release improved the dangerous-rm check, which flags risky removal commands, so that it also flags a removal in three more cases:

- at a shell variable followed by a top-level directory name
- at a variable derived from the working directory
- at a target made up only of backslashes

Two of these three additions involve variables, so removals of those kinds are flagged even though the path is not written out in full.